**Computer use on macOS in Claude Code 2.1.329**

Computer use on macOS received two changes in Claude Code 2.1.329 (November 19, 2026). It was updated to newer safety rules, with the result that some actions are refused and some apps have less access. It was also changed to give up on an app launch that has not finished after 30 seconds.